Webhook deduplication in the Modal self-hosted sandbox demo of Anthropic's claude-quickstarts repository works on the event ID. The IDs are kept in the container's memory, and the demo tracks "handled" deliveries and "in flight" deliveries separately. The mechanism is only best effort: Modal may serve a retried delivery from another container, whose memory is not the one where the event ID was recorded.